# Pre-Deployment Checklist: Claude Haiku 5.5 on a Cloud Platform

Use this list before deploying an app that sends thinking blocks back to Claude Haiku 5.5. The same items hold for Claude Fable 5.1, Opus 5.5, and Sonnet 5.5. All four are marked "Possible 400 error" for the prefix check, the test that `system`, `tools`, and earlier messages haven't changed since a block was produced. The list assumes `prefix_mismatch_behavior` is unset.

- [ ] **Confirm that the check applies.** It runs on the Claude API and some cloud platforms. It covers blocks produced by a model with preserved thinking on requests to such a model. On the Claude API, Claude Opus 5 neither performs the check nor has its blocks covered, so clean results there say nothing about Haiku 5.5.
- [ ] **For Amazon Bedrock, find the AWS account's first-use date.** What matters is the first use of any Claude model on Bedrock. On or after August 31, 2026, the 400 error applies. An earlier date means either outcome is possible.
- [ ] **For Claude Models on Google Cloud (Google managed), find the project's first-use date.** The cutoff is also August 31, 2026, measured per Google Cloud project and for any Claude model there. Projects that started on or after it get the error; those that started before it can get the error or not.
- [ ] **Know what "no error" means.** The request goes through, the failing blocks reach Haiku 5.5 like any other input, and you pay for them. Claude then works from reasoning about content that has changed since.
- [ ] **Cover both outcomes in code.** Catch the 400 error, and watch for failing thinking that reached Claude.